**We've had HIPAA set up for Claude Code for a while. Why can't we get cloud sessions or Remote Control?**

Your Claude organization may be on the earlier HIPAA configuration rather than the unified one. The earlier configuration applies to Claude Code (local mode) and Cowork (local mode), meaning local sessions as opposed to cloud sessions. Under it, three features aren't available: cloud sessions, cloud scheduled tasks, and Remote Control.

The unified HIPAA configuration, an organization setting on Claude Enterprise plans, does include those three. Check which configuration your organization has applied. If you move to the unified one, the features still aren't turned on by that change. Your Business Associate Agreement (BAA) covers each only after the unified configuration is applied and an Owner has the feature turned on.